**Q: New professor, zero past exams. Does exam-forecast still work?**

Not as a forecast. The exam-forecast skill in the law-student plugin of Anthropic's claude-for-legal repository works by finding patterns in past exams, so when the professor is new and no past exams are available, it cannot forecast. Its instructions tell Claude to say so plainly. The fallback is syllabus-based only: a list in the spirit of "these are the subjects covered". That list reflects what your course covers, without the subject weights, recurring traps or question-style patterns that the skill would otherwise draw from a professor's earlier exams.